**Q: A teammate can't add an MCP server on their laptop in Claude Desktop. How can I tell from the Compliance API whether our org's setting for that was changed?**

Query `GET /v1/compliance/activities` and look through the `updates` arrays of `ClaudeOrganizationSettingsUpdated` activities for the type `claude_desktop_local_mcp_servers_disabled`. It records a change to the Claude Desktop "Allow local MCP servers" setting, which determines whether members may add MCP (Model Context Protocol) servers that run on their computer.

Read the value carefully, because it is inverted. A `current_value` of true means "Allow local MCP servers" is off after the change, while false or null means it is on. `previous_value` follows the same rule for the state immediately before the change.